**I assumed the Python MCP SDK would have one object for discovering tools and another for running them. How many do I have to juggle?**

Just one. In the Python SDK for the Model Context Protocol (MCP), `Client` is the single object your program uses to talk to a server. Listing the server's tools is a method on it, and so is calling one of those tools.

The "Build an MCP client" tutorial (docs version 2026-07-28, requiring Python MCP SDK 2.4.0 or higher) imports it from `mcp`, keeps the connected instance as `self.client`, and lists tools through it:

```python
from mcp import Client

# inside an async method, once self.client is connected
response = await self.client.list_tools()
```